**One question from a shell script**

Kofi, a data analyst, wants a script to ask Claude Code a single question and print the answer. He writes `claude -p` on its own line, expecting to be asked for the question afterwards, and the script fails:

```text
Error: Input must be provided either through stdin or as a prompt argument when using --print
```

The `-p` flag, long form `--print`, puts Claude Code in non-interactive mode, which requires a prompt. Passing it with no prompt and nothing piped on stdin produces this error anywhere, even in a proper terminal. For one-shot use, Kofi can supply the prompt in either of two ways, as an argument or through a pipe:

```bash
claude -p "your question"
echo "your question" | claude -p
```

Either form gives non-interactive mode the input that the error asks for.